An allow rule in Claude Code's own settings files keeps a tool permitted in Code sessions of Claude Desktop on 3P until someone removes the rule. Setting `mcpPersistentAlwaysAllowEnabled` to `false` or `mcpScheduledTaskApprovalLifetimeDays` to `0`, the managed keys that restrict standing approvals, doesn't cancel it. For a scheduled task, the rule sits in the project's `.claude/settings.local.json`. The built-in Microsoft 365 connector's write tools are the exception: the rule is ignored for them while `mcpPersistentAlwaysAllowEnabled` is `false`, and in a scheduled task's run in the Code tab.